**Cheat sheet of organization and person filters in the Compliance API?**

*Experienced with the feed, new to chats and sessions. Just want the parameter names.*

The organization filter is the same across all three, and the person filter changes name once:

| Query | By organization | By person |
| --- | --- | --- |
| Activity Feed | `organization_ids[]` | `actor_ids[]` |
| Chats and messages | `organization_ids[]` | `user_ids[]` |
| Remote session list | `organization_ids[]` | `user_ids[]` |

`organization_ids[]` takes either the bare `uuid` from List organizations or the `org_`-prefixed ID. Both person filters take the `user_...` IDs that List organization users returns. The local session list is left out of the table because it has neither an organization filter nor a user filter. For local sessions, read `user.id` on each session object.